While tidying a shared HTTP client, an engineer on a museum audio-guide project removed what looked like an unused `anthropic-beta` value. Since then, retries of refused requests on a second Claude model fail with a 400 error:

```text
fallback_credit_token: Input should be a valid string
```

The removed value was the beta for fallback credit, the feature that lets a refused request run on another model without a second charge to cache the conversation. The project sends `fallback_credit_token` as an object, and the object form is accepted only when the request carries the `fallback-credit-2026-07-01` beta. One fix is to restore the header:

```text
anthropic-beta: fallback-credit-2026-07-01
```

The other is to send the token as a plain string. When restoring the header, keep the betas identical on the refused request and the retry, because a beta on only one of them can fail the match.